**SDK middleware, Apple Foundation Models and OpenAI SDK compatibility**

SDK middleware is a hook in the Anthropic SDKs that runs a developer's code at two points: before each request is sent and after its response is received. Apple Foundation Models is a Swift package that makes Claude available as a language model in Apple's Foundation Models framework. OpenAI SDK compatibility is a layer for calling the Claude API with the OpenAI SDK, and it is meant for testing and comparing models. The last two are Messages API features.